# Renaming a file defeats an extension rule

A university department filters uploads to Claude by extension and feeds whatever passes into a document parser. A tester renames a blocked file and it sails through.

The filter is an Inference hooks server, which gives allow or deny verdicts for a Claude Enterprise organization. File frames from file checks (beta) must be handled as untrusted input:

- The caller can choose `file_name`, and Anthropic can also clean or shorten it.
- The caller can influence `media_type` and `size_bytes`.
- None of those three fields has to match the real file.
- `content.data` is what the caller sent, unchecked. It can be malformed or built deliberately to harm a parser.

A rule about what a file really is can't rest on the name, type, or size fields alone. With **Send file content** on, the department can examine the bytes when `content.type` is `base64`, using parsing code prepared for hostile input.